A developer writes a Python help desk for hotel staff and wants the long policy prompt ready before the morning shift's first question. A prompt cache pre-warm through the Python SDK for the Claude API does this. With `max_tokens=0`, the API reads the prompt, writes the cache at the `cache_control` marker and generates no answer.

```python
client.messages.create(
    model="claude-opus-5-6",
    max_tokens=0,
    thinking={"type": "adaptive"},
    output_config={"effort": "high"},
    system=[{
        "type": "text",
        "text": SYSTEM_PROMPT,
        "cache_control": {"type": "ephemeral"},
    }],
    messages=[{"role": "user", "content": "warmup"}],
)
```

Here `SYSTEM_PROMPT` holds the hotel policies, and the model is Claude Opus 5.6. The `thinking` and `effort` values are examples. They should equal what the help desk's real requests send, because both settings are rendered into the prompt, and a mismatch can write an entry that real traffic never hits.